An operations manager named Adaeze is tidying her firm's client list. She needs to add a new household, correct details on another, and remove an entry that was made twice. She wonders how much of this Claude can do.

Her firm uses Nevis, a wealth management platform whose MCP connector lets users work with Nevis from Claude. The connector names five client tools:

```
nevis_create_client
nevis_get_client
nevis_update_client
nevis_list_clients
nevis_list_client_summaries
```

Adding the household corresponds to `nevis_create_client`, and the correction corresponds to `nevis_update_client`. For looking clients up, there are `nevis_get_client`, `nevis_list_clients` and `nevis_list_client_summaries`. The duplicate is a different matter. The Nevis connector's tool list includes no tool for deleting a client; its delete tools cover comments, notes and tasks only. Adaeze needs an active Nevis account to use any of these tools.